Personal connectors are one of two ways Claude Tag, Claude working in a team's Slack channels, reaches other tools after launch. They are a member's own claude.ai connectors, which Claude can use for that member's requests in a channel. The admin setting up Claude Tag connects nothing for them, and members approve that use themselves. The other route is access given to Claude itself, with credentials that belong to Claude.